**Inherited a script containing `setup renew-cert --renew-before=720h`. Why 720, and is it okay that this fires on a timer?**

720 hours is 30 days, and running it on a timer is what the setting is for. `setup renew-cert` belongs to the setup component of MCP tunnels on Claude Platform (research preview) and issues a new server certificate from the stored CA. With `--renew-before=720h`, the command is a no-op while the existing certificate has more than 30 days of validity left, so a fixed schedule is safe.

```bash
docker compose run --rm setup renew-cert --renew-before=720h
```

Keep the flag in the script. Without it, `--renew-before` falls back to `0`, and every scheduled run reissues the certificate.